A tooling lead at an e-commerce company had already narrowed which plugin catalogs her developers could use in Claude Code. Then she saw a teammate start Claude Code with `--plugin-dir` pointed at a folder he had cloned, and she wondered whether she could switch that route off for the whole organization.

She can. With Claude Code managed settings, an administrator can turn off the `--plugin-dir` flag, the `--plugin-url` flag and the `CLAUDE_CODE_PLUGIN_DIRS` environment variable. This is a separate control from allowlisting or blocklisting marketplace sources, so an administrator who cares about both configures both. One consideration for reviewers: the pre-install inspection command uses one of these flags.

```shell
claude --plugin-dir <plugin directory> plugin details <plugin name>
```

That command reads a plugin's files without starting a session and prints its `Component inventory`.